**Whose message is a mid-turn message in the SDK or `claude -p`?**

From Opus 4.8 on, a message that arrives mid-turn through the SDK or `claude -p` is treated as coming from the user wherever feature flags aren't fetched, for example on clouds or when telemetry is off. Claude Code made this change in version 2.1.332. A developer whose program relays text in such messages should flag that text with `isSynthetic: true`.